**Q: So we keep improving our agent, which is great, but the deployment we manage with Anthropic's Terraform provider is still running the version from the day we created it. We never set a version at all. How do we get it to keep up?**

Set `agent.agent.version` in the `anthropic_beta_deployment` resource to the agent's `version`. That is how a deployment follows new versions of its agent.

What you are seeing is the expected result of leaving the attribute out. Without `version`, the deployment pins the latest agent version when it is created or when the agent `id` changes, and versions released after that are not picked up. The attribute is a Number and sits beside `id` in the inner `agent` object.